**Two ways to spoil an edit by working out of order**

A newly written slide can vanish from an unpacked deck, and a duplicate can arrive carrying text meant only for the original. The pptx skill in `anthropics/skills` traces the first problem to `clean.py`, which removes every slide not listed in `<p:sldIdLst>`, however recent. The second comes from `add_slide.py`, whose copy is verbatim and so includes edits already made. Both are avoided by the skill's ordering rule: add, delete and reorder slides first, and change slide content only afterward.